`/v1/messages/count_tokens` is the path on the Claude API that performs token counting, and it is called with the HTTP method `POST`. The endpoint goes by the short name `count_tokens`. Its job is to give accurate token counts against Claude models. Because those counts are model-specific, a request to this path should carry the model ID that will later be used for inference.